Anthropic's Legal Productivity Plugin, in its compliance-check skill, states three deadlines for data subject requests under CCPA/CPRA. The initial acknowledgment is due within 10 business days. The substantive response is due within 45 calendar days. An extension of 45 days is available with notice. A data subject request here means an individual's request about their personal data, such as an opt-out of sale/sharing. The skill tells users to verify current requirements with authoritative sources.